After getting the six-document search demo to work, a consultant for a chain of garden centres wants to go further. Her client has a large catalogue of plant-care guides, and she needs a fuller walkthrough that includes a proper store for all the vectors.

The demo she ran comes from the Claude Cookbooks embeddings guide, which calls it a brief motivating example: it embeds texts with Voyage AI's `voyage-2` and compares them using NumPy. For a detailed treatment of RAG with embeddings, including vector databases, the guide points to its RAG cookbook, the notebook `third_party/Pinecone/rag_using_pinecone.ipynb`. RAG is the architecture in which, the guide notes, embedding-based search is popular. The vector database part matters for her catalogue, because the guide recommends using the capabilities built into most vector databases when finding the K nearest embedding vectors over a large corpus.